Noor brings a teammate's folder of agent files into her Claude Code session with `--add-dir`. One agent file declares its own MCP server inline, with a command that generates login headers. The server's tools aren't available, and the command shows no sign of having run.

Claude Code applies a trust rule here. The command is a `headersHelper`, which executes as an arbitrary shell command, so Claude Code checks where the agent file came from: the project, for a file in its `.claude/agents/` directory, or an `--add-dir` directory. Until that project or directory itself is trusted, Claude Code doesn't load the inline server at all, and the helper therefore never runs.

This is stricter than the treatment of a server in a project `.mcp.json`, which connects with its static `headers` alone while untrusted. Noor needs to trust the added directory itself before the server loads.